**Q: I'm new to Claude Cowork. How do I get the Claude for Financial Services plugins into it?**

Open **Settings → Plugins → Add plugin** in Cowork, then use either of two methods. The first is to paste the repository URL, `https://github.com/anthropics/financial-services`, and pick the agents and verticals you want from the marketplace list. The second is to upload a zip. You can zip any directory under the repository's `plugins/` folder and drop it in. To add just the Pitch Agent that way, for example, you would zip `plugins/agent-plugins/pitch-agent/`.